A release engineer, Mei, is building a GitHub workflow with several stages. An AI step examines a change, and later steps must act on what it found. Free-form paragraphs are hard for those later steps to use, and she would rather not write code to pick answers out of prose.

Claude Code Action addresses this with its structured outputs feature. The action returns validated JSON results, and those results automatically become GitHub Action outputs. Two properties matter to Mei. The JSON is validated, and its conversion into outputs is automatic. The feature is meant for complex automations such as hers, in which Claude's result is one input to a longer chain of steps.